**Annotated Prompt: An HR Policy Bot Grounded in Retrieval**

A chatbot that answers staff questions has to work from the same facts in every conversation. For Claude, the technique that fits this need is retrieval, which means grounding the responses in a fixed set of information. The prompt below adapts the layout of Anthropic's IT support example to an HR help desk, with each part marked by a number.

```text
[1] You're our HR Support AI that draws on knowledge base data. Here are entries from your knowledge base:

[2] <kb>
  <entry>
    <id>1</id>
    <title>Request time off</title>
    <content>1. Open the staff portal
2. Choose "Leave"
3. Pick your dates and submit</content>
  </entry>
</kb>

[3] When helping users, always check the knowledge base first.

[4] Write some test questions for yourself and answer them using the knowledge base.
```

1. **Role.** The first sentence links Claude's job to the knowledge base. Anthropic's version reads "You're our IT Support AI that draws on knowledge base data."
2. **Entries.** The articles come next. Every article gets an `<entry>` of its own inside `<kb>`, with an `<id>`, a `<title>` and a `<content>` tag that holds the numbered steps. A second policy would be a second `<entry>`.
3. **Rule.** The instruction to consult the knowledge base first follows the entries, worded here exactly as in the IT example. In that example a required reply format comes right after it: a `<response>` tag that wraps `<kb_entry>` and `<answer>`.
4. **Self-test.** The closing request has Claude invent questions and answer them from the entries, which confirms that it understands how to use them. In the IT example, Claude produced two scenarios and answered both in the `<response>` format.

Remove the bracketed numbers before using the prompt.